**`platform_organization_created` (Claude API compliance activity)**

`platform_organization_created` appears in the results of `GET /v1/compliance/activities` in the Claude API when an owner of the organization creates a Claude Console organization under the same parent organization. Its `admin_email` field holds the email address of the new organization's initial administrator. Its `parent_organization_id` field identifies the parent organization that both organizations belong to, in a form such as "parent_org_01HX...".